**Rebuilding the conversation after a partial call**

Code that copies every streamed block into the following request has one case to filter out. With strict tools (`strict: true`) on the Claude API, a call may stop midway even though some of its input already reached you. You can spot it by position and state: nothing follows it, its input is truncated, and `content_block_stop` never arrived for it. That is an open `tool_use` block, and it must not be sent back.